**What exactly should I request before integrating with our Claude Enterprise org?** *I was going to file a ticket for an `sk-ant-admin` key, since that's what I used at my last job. The integration reads analytics, groups, custom roles and spending caps.*

Ask for a different credential. Claude Enterprise organizations call those endpoints with a scoped key, which the organization's primary owner creates in claude.ai with scopes matching the calls you'll make. An `sk-ant-admin` key is not the one to use.

Current Anthropic SDK releases have all four areas under `client.beta.organization`: `.analytics` for the Claude Enterprise Analytics API, `.rbac_groups` and `.rbac_roles` for role-based access control groups and roles, and `.spend_limits` for spend limits. For reading custom roles, put `read:members` in your request, since that is the scope those reads use.